On a data team, Aisha has used a reporting plugin in Claude Code for months. She tries to add a newer dashboard plugin, and the install fails with a message that includes `has conflicting version requirements`. Her first worry is that the failed attempt broke the reporting plugin.

It didn't. Both plugins depend on the same third plugin, each with a version constraint, which is a semantic-version range in `plugin.json`. The installed reporting plugin requires `~2.1`, and the dashboard plugin requires `~3.0`. No version satisfies both, so Claude Code fails the install of the dashboard plugin. The reporting plugin and the shared dependency stay as they were.

The ranges need to overlap before both can be installed. The reporting plugin's author can test against the newer dependency release and publish a new plugin version with a wider constraint.